A Claude for government user who has not selected a model or an effort level in Claude Desktop's model picker still needs a model when opening a new chat, task, or Code session. On a seat tier that the organization created (a self-managed tier), the owner can decide which one that is, selecting among the models the tier allows. The field that holds this choice is **Default model**.